**Why an effort label is relative to its model: Claude Sonnet 5**

Every request to Claude Sonnet 5 on the Claude API runs at some level of effort. The effort parameter decides how much intelligence is bought with how many tokens: moving down the scale gives up capability in exchange for faster, cheaper responses. The five levels, from top to bottom, are `max`, `xhigh`, `high`, `medium` and `low`.

Most use cases are served by `high`, which is the default and balances token usage against intelligence. The hardest coding and agentic work calls for one step up, to `xhigh`. The extremes have narrower purposes. `max` places no constraint on token spending and yields the absolute maximum capability. `low` is meant for short, scoped tasks and for latency-sensitive workloads where intelligence is not the sensitive factor; given a moderately complex task, Claude Sonnet 5 at `low` carries some risk of thinking too little.

These names describe positions on one model's scale, and they do not transfer unchanged between models. Claude Sonnet 4.6 also defaults to `high`, yet its `high` is roughly comparable in intelligence to `medium` on Claude Sonnet 5, and its `max` to `high` on Claude Sonnet 5. A team that upgrades and leaves the default alone is therefore running at about the level that Claude Sonnet 4.6 reached at `max`.

This shift matters for measurement. A chart that sets `high` beside `high` compares two different intelligence levels under one word. To benchmark Claude Sonnet 5 against Claude Sonnet 4.6, record how long the thinking actually is at each setting, and pair the settings whose observed thinking lengths match, whatever their effort names are.